Payment options for the Claude API depend on the kind of customer. Standard accounts can use major credit cards, and their credits are bought in the Claude Console at `platform.claude.com/spending/billing`. Enterprise customers are able to arrange invoicing, as well as other payment methods. All payments are made in USD.